Section 6.2.2, "Formulation, Appearance, Packaging, and Labeling," is part of the NIH-FDA clinical trial protocol template for Phase 2 and 3 IND/IDE trials, which Anthropic's anthropics/healthcare GitHub repository includes as an asset of its clinical-trial-protocol skill. It instructs protocol writers to describe the formulation, appearance, packaging and labeling of both the study intervention (the drug, biologic or device under study) and the control product, as supplied, and to name the manufacturer of each. According to the template, these details can usually be taken from the Investigator's Brochure (IB), the package insert or device labeling.